Understanding how far Claude has been adopted and planning what to invest in it are the tasks that a Claude Enterprise organization can bring to smart reports. Judging how well a particular employee performs is not one of those tasks, and neither is making an employment decision. Smart reports were not built for those two uses and should be kept out of them.